**Got `max_workflow_runs_error` with a null run ID. What happened?**

Your session hit its cap on open workflow runs. In Claude Managed Agents dynamic workflows (beta), a session allows 10 runs open at once by default, and idle runs count toward the 10. A workflow run is a job the agent starts to process many pieces of work across threads.

When the agent tries to start a run at the limit, the start is refused. Its tool call gets an error, no run is created, and a `workflow_run.error` event reports it with these values:

```
workflow_run_id: null
error.type: "max_workflow_runs_error"
```

The cap covers only runs open simultaneously. A session has no limit on how many runs it has over its life.